**Q: My understanding is that I can't paste the `app-with-deps` file into an inline script as it is, and the export line has to be converted first. Is that right?**

Yes, that is the approach in the `build-mcp-app` skill of Anthropic's `mcp-server-dev` plugin. The `@modelcontextprotocol/ext-apps` package ships a self-contained browser build of about 300KB at its `app-with-deps` export. It is minified ESM (ECMAScript module code) that ends in `export{…}`. To use it from an inline `<script type="module">` block in an MCP-app widget, rewrite that statement at build time into a global assignment, `globalThis.ExtApps={…}`, in which each exported name maps to its local name. The skill chains this call onto the bundle text it has read from disk:

```ts
.replace(/export\{([^}]+)\};?\s*$/, (_, body) =>
  "globalThis.ExtApps={" +
  body.split(",").map((pair) => {
    const [local, exported] = pair.split(" as ").map((s) => s.trim());
    return `${exported ?? local}:${local}`;
  }).join(",") + "};",
);
```